Server-side fallback makes the API responsible for a second attempt after a refusal. It is a Claude Platform feature: when a request is refused, the API retries it on another model and sends back one response. The retry takes place inside the API call that the app already made. The feature is in beta, and requests use the beta header `server-side-fallback-2026-07-01`. A refusal is still a possible final outcome, reported as the stop reason `refusal`.